**How often Claude asks before acting on an internal site in Claude Desktop 3P**

Each action that Claude takes in the built-in browser on a private-network site normally needs the user's answer in Claude Desktop on third-party (3P). Four routes stop the questions, each under its own conditions. A user can add the site to **Allowed sites**, pick **Allow for this session** in a thread of a project with a project chat, rely on one of the Code session cases (**Allow for this session** or bypass permissions mode), or choose **Always allow** in a Code session. An administrator who wants none of these to work sets `mcpPersistentAlwaysAllowEnabled` to `false`.